**Q: I've run an estimating desk for years, and I assumed that in Claude for Manufacturing's `rfq-to-quote` chain the quoting skill owns all the metrics by itself. Is that how it's set up?**

Only partly. The `rfq-to-quote` chain, which carries a request for quote from arrival to a drafted quote, names three metrics, and `quote-build` is sole owner of two of them: hit rate and the unbid book. The third, quote turnaround, has two owners. It belongs jointly to `customer-inquiry-intake`, the skill that handles steps 1 to 5 when the inquiry lands, and to `quote-build`, which handles steps 9 to 11. The remaining member skill, `data-consolidate`, is not named as an owner of any of the three.